By default, listing an organization's invites with the Claude API mixes pending, accepted and expired invites in the results. To see only some of them, for instance just the pending ones, supply `pending`, `accepted` or `expired` through the optional `statuses[]` query parameter. Sending it more than once returns invites that have any of the given statuses. The parameter belongs to `GET /v1/organizations/invites`, known as List Invites, in the beta organization API.